**What belongs in `metadata.user_id` for Linked billing (beta, Python SDK example)**

`metadata.user_id` holds an opaque ID for the person behind a Claude API request. It's useful in Linked billing, the beta feature that bills requests to a customer's Claude organization, because a customer-paid request names the customer's profile rather than the individual's. Send both values together. A name, email address, or phone number is never allowed in this field.

```python
message = client.beta.messages.create(
    model="claude-opus-5-6",
    max_tokens=1024,
    messages=[{"role": "user", "content": "Hello, Claude"}],
    betas=["user-profiles-billing-2026-10-01"],
    user_profile_id="uprof_01HV9Z",  # the customer's profile
    billing_policy={"type": "billing_policy", "bill_to": "user_profile"},
    metadata={"user_id": "p-48d1c7"},  # opaque ID for the person
)
```